**Is there a "cancelled" status for tool results?**

*User hit stop, so I sent `status: "cancelled"` on the async tool call's result. Got `Input should be 'running', 'completed' or 'failed'`. What's the spelling for cancel?*

There is no such value. The `status` field of a `tool_result` block in the Claude Messages API accepts exactly three strings: `"running"`, `"completed"` and `"failed"`. Anything else returns this 400 `invalid_request_error` before Claude is called. Change the block's `status` to one of the three, and use `content` for the detail, such as a sentence saying that the user stopped the work. If you choose `"failed"`, `content` must be non-empty and contain only text.